At a logistics company, code review happens in an in-house web tool at `reviews.example.com`. Developers click the pull request badge in Claude Code's footer, land on `github.com`, and then retype the number into the internal tool.

The Claude Code setting `prUrlTemplate` removes that detour. It is a string, unset by default and valid in any settings file, that redirects the PR links Claude Code renders in the footer badge and in tool-result summaries. Five placeholders are filled from the PR URL: `{host}`, `{owner}`, `{repo}`, `{number}` and `{url}`. A template may use any of them.

```json
{
  "prUrlTemplate": "https://reviews.example.com/{owner}/{repo}/pull/{number}"
}
```

Only links that Claude Code renders itself are rewritten. PR numbers that Claude types in a message, GitLab merge request links and URLs lacking the `/pull/<number>` shape stay as they are.